Three retries, three identical failures: the deployment job at a weather-alerts software company can't create its new Claude Platform workspace, and each response contains `baa_confirmation_required`. The on-call developer has rechecked the bucket fields and is about to add a longer retry loop.

The request is an Admin API call that creates a workspace with Enterprise Frontier Safeguards (EFS) on. When such a call returns `baa_confirmation_required`, the fix is to create the workspace in the Claude Console instead. An Organization Admin opens the Workspaces page, follows **Create workspace**, and selects **Enterprise Frontier Safeguards**, the company's bucket for both storage settings, and its key if it uses one. BAA stands for Business Associate Agreement. EFS isn't covered under a BAA, and protected health information must not be sent to the new workspace, whichever way it's created.